**Questions and Answers on the Zebra BI Plugin for Claude**

*What is it?*
Zebra BI is a Claude marketplace plugin in which the Zebra BI MCP connector comes bundled with skills that use it. Its listing offers interactive charts and tables of business data in IBCS style (the notation that Zebra BI visuals follow), explanations of variances, and data stories.

*Which skills are listed?*
Six are named: chart-from-data, data-source, data-story, excel-visual, story-artifact and story-brand.

*Where can the data come from?*
The data-source skill handles three kinds of location. The first is a local file in CSV or Excel format. The second is an Excel file kept in SharePoint/OneDrive. The third is a Power BI semantic model, which is reached through a Power BI/Fabric MCP.

*Does the dataset have to be identified repeatedly?*
As the listing describes it, data-source resolves a dataset once and then remembers it. The skill also profiles the data, with encoding and date order among the things it examines.

*Which skill shows figures as a chart?*
For presenting findings from sales, costs, budgets, KPIs (key performance indicators) or similar business data, the listing points to chart-from-data. That skill displays the figures as an interactive IBCS-style Zebra BI chart or table.

*What tool does chart-from-data rely on?*
It uses the `render_visual` tool.